Before filing a ticket, an engineer on a public-library book recommender running Claude Sonnet 5.5 wonders how far to trust the label on a failed comparison. `prefix_diff.py`, which diffs consecutive captured requests for edits that break preserved thinking (the Claude API check on replayed `thinking` blocks), printed `MISMATCH` with this verdict:

```text
kind=system_changed; pattern=system_rerendered; sections=system; changed_validated=system.0
```

The verdict uses the API's vocabulary and points at the first `system` block. With it comes an attribution line that names the site and the first changed character, which shows the engineer what text differs.

The `pattern` value deserves less trust. It is the script's guess, phrased in the API's words. When the conversation is replayed against the API and the API's own header names a different pattern, the header is the authority, and the ticket should carry that value.